Mei-Lin is a graduate student in a biology lab who has decided to build her first AI agent with the Atomic Agents framework. She has three worries: she doesn't know how to move through the work, she expects a great deal of detail to absorb, and nobody in her lab can tell her whether she is doing things the recommended way.

The Atomic Agents plugin, listed in the Claude marketplace, names three features that line up with those worries. Its listing says that it "Features guided workflows, progressive-disclosure skills, and best practice validation." Guided workflows address how to proceed. Progressive disclosure is the general term for revealing detail in stages, and the listing applies it to the plugin's skills. Best practice validation is the checking of work against best practices. Mei-Lin can find the plugin and its install option at claude.com/marketplace/plugins/atomic-agents.